Bitrise MCP, the Claude marketplace plugin for mobile CI/CD on Bitrise, has a set of tools for CodePush updates and metrics. Six of them concern updates: `codepush_generate_update_upload_url`, `codepush_get_update`, `codepush_get_update_status`, `codepush_list_updates`, `codepush_patch_update`, and `codepush_delete_update`. A seventh tool, `codepush_get_metrics`, retrieves CodePush metrics. The plugin makes these tools available to an AI assistant.